**Q: QuickBooks returns `profile_info_required` during Small Business plugin onboarding. Skip the cash flow report?**

No, the report should still run. The smb-onboard skill in Anthropic's Small Business plugin treats that status as a sign that QuickBooks is missing business_name or industry. It tells Claude to collect the missing information first and to call the `quickbooks-profile-info-update` tool with the owner's business name, taken from interview question 1 ("What kind of business do you run? Give me the one-liner."). After that update, Claude runs `cash-flow-snapshot`, the prove-value recipe that onboarding pairs with any accounting ledger. The skill's checklist is explicit on the point: "Do not skip the recipe — collect the missing info first."